Five columns describing cost-of-goods-sold (COGS) lots separate TRES Finance's deepest transaction export from the Realized Gains & Losses report: COGS Lot Date, COGS Lot Price, COGS Lot Quantity, COGS Lot Wallet and COGS Lot TX Hash. Everything else in Realized Gains & Losses carries over, all within a single raw_data tab. The TRES Finance report catalog names this export Cost Breakdown Raw Transactions and gives it the API type `COST_BREAKDOWN_RAW_TRANSACTIONS`.